**When should an executor ask for advice? Orientation, substance and completion**

Consultation has a schedule in Claude's advisor tool, a beta feature through which an executor model (the one doing the work) calls a stronger advisor model. The tool's built-in description already nudges the executor to call near the start of a complex task and when it runs into difficulty. Research tasks typically need no further prompting. For coding tasks, Anthropic suggests a timing block for the executor's system prompt that sets out the schedule in detail.

The block presents `advisor` as a stronger reviewer that takes no parameters and receives the conversation history automatically. It then separates two kinds of activity. *Orientation* means finding files, fetching a source or seeing what is there. *Substantive work* means writing, editing or declaring an answer. The call belongs between them: after orientation, before substance. Further calls are requested when the executor is stuck, when it is considering another approach, and when it believes the task is complete.

The completion call has a precondition. The executor first makes its deliverable durable by writing the file, saving the result or committing the change. An advisor call takes time, and if the session ends during it, a saved result persists while an unwritten one is lost.

Frequency depends on the length of the task. Anything longer than a few steps gets at least one call before the approach is chosen and one before the work is declared done. A short reactive task, where the tool output just read dictates the next action, needs no repeated calls, because most of the advisor's value comes from the first one.